Every call comes back `404`, even the simplest read. The developer seeing this works at a solar panel installer and is writing her first program to control how Claude is set up in the company's Slack. She has checked her URLs three times.

She is calling the Claude Tag API, which is in beta and available to Claude Enterprise organizations only. Each request has to opt in to the beta with a header:

```text
anthropic-beta: experimental-claude-tag-2026-10-21
```

Two conditions make every Claude Tag API endpoint return `404`: the beta header is missing, or the API isn't enabled for the organization. She should add the header to all requests, and if the `404` responses continue, check that her company's organization is a Claude Enterprise organization.